**Q: I never remember what vendor terms like "2/10 net 30" are worth. Will the ap-processor skill in Anthropic's Small Business plugin just repeat the code at me?**

It is told to do the opposite. The skill's Payment Run reference instructs Claude: "Show the dollar value, not the terms code."

The reference gives the arithmetic itself. Terms of 2/10 net 30 on a USD 10,000 bill are worth USD 200 for paying 20 days early, which is 2 percent of the bill. Its made-up worked example applies the same rule to a USD 6,200 Watsco bill at 2/10, listed as worth USD 124 if paid by Friday.

Bills with an early-pay discount worth taking rank second in a proposed payment run, right after bills that are already late.